A student can hand work to an AI to complete, or can work alongside the AI so that it adds to what the student produces. When the aim is learning, the second approach has more value. The AI Fluency Framework, also called the 4D Framework, names the first approach automation and the second augmentation. Recognizing the difference between the two is one of the learning objectives of the framework lesson in Claude Academy's AI Fluency for Students course.